**What score does a speed change have to hit on my eval?**

*New to this. I have an eval, meaning a scored test set for my Claude API app, but nobody gave me a pass mark for latency changes.*

With no instruction on quality, a change that can alter answers has to score no worse than today's setup, allowing for normal run-to-run noise. That is the default bar for Claude API latency work.

The bar moves only when the application's owner allows a quality drop. The floor is then whatever number the owner gave. If they allowed a drop without giving a number, the eval's own passing score serves as the floor.